**How many tokens of context the model has, as seen by a hook**

To learn the size of the model's context window, a Claude Code hook (a handler triggered by a lifecycle event) reads a token count like `1000000` or `200000` from its JSON input. That count should not be taken as the auto-compact window, which may be smaller. It is available from v2.1.345 on events including `PreToolUse`, `PostToolUse`, `PermissionRequest`, `Stop` and `SubagentStop`, under the key `context_window_size` inside the `context_window` object.

```json
{
  "hook_event_name": "PreToolUse",
  "context_window": { "context_window_size": 1000000 }
}
```